**Onboarding a junior dev to Claude tool use next week. I'd like to show her the raw traffic behind the smallest possible case. How much is there to read, and does anything annotate it?**

In Anthropic's example "Reading the requests of a Messages API tool loop," a single tool call has two requests behind it, each with its own response. That makes four items to read in total. The example goes through them field by field, which suits a teaching session: she can follow each request and each response in order and see what every field holds. It is one of the thinking examples for Claude Platform, and it keeps to that one tool call.